# Two questions that classify every stop on the primary thread

When async tools are on in Claude Managed Agents (beta, header `managed-agents-2026-04-01`), a turn can stop while the agent's scripts, which make its tool calls, are still open. Each stop on the primary thread is described by two answers: whether scripts can make new calls, and what your next message does.

**Stops that block new calls.** The budget and a refusal both make new calls fail, and the failed calls leave no event. They differ on messages. At the budget, your next message gets a 400 error, and one that the API accepted right before the cap is held at least until the budget is raised or removed. After a refusal, the message is accepted and scripts stay open. The agent can read it before they end, and calls keep failing until the agent produces a response that isn't a refusal.

**Stops that allow calls and keep scripts.** This group holds `billing_error`, the tool use limit (`tool_use_limit_reached_error`), the compaction limit (`compaction_limit_reached_error`), and other `exhausted` errors from a model request. An `exhausted` error is a `session.error` event whose `retry_status` type is `exhausted`. The agent can read your message while scripts are still open. After a `billing_error`, the `auto` permission policy may deny calls on account of the error.

**The stop at which a message ends scripts.** After another `exhausted` error from outside a model request, calls can still run, but your next message ends the scripts. It does so only when it arrives before the thread idles, it spares a script that waits only on you, and it doesn't cover an error raised as the thread starts to run again. On a subagent's thread, this behavior follows every stop except the budget.

Some `exhausted` errors belong to no group, because they end the scripts directly and aren't stops.